**`~/.claude/projects/` and relaunching workflows in a background session**

`~/.claude/projects/` is where Claude Code keeps session directories, and it matters when relaunching a dynamic workflow (a JavaScript script that orchestrates subagents) in a background session. If Claude started the run from the path of a script file located outside `~/.claude/projects/`, such as a script in your working directory, Claude cannot relaunch that run in the background session. Whenever a relaunch there fails with `nothing to resume`, ask Claude to start the workflow over as a new run.